Each time her team shipped an internal plugin, Beatriz edited the Claude Desktop configuration to paste in a new commit hash. The plugins live in a private repository, the entry has a credential, and it is marked to install automatically in the company's third-party (3P) deployment.

Claude Desktop v18.57950.1 (2026-12-08) removed the need for that chore. It changed `allowedPluginMarketplaces` so that a marketplace in a private repository that has a credential and installs automatically no longer needs a commit SHA, and follows the newest version. Beatriz can drop the SHA from such an entry and let it track new releases. The change had a side effect worth checking: entries of this kind that were already marked automatic started to install after the update, so she should review any that she had left in the list.